# Decision guide: where a Claude Code mod should put its data

A mod is extension code belonging to a Claude Code plugin. As of version 2.1.333, the right place for a mod's data depends on what has to happen to that data afterwards.

**Should the value track the conversation?** Set it with `$.state.set` and pass `lasts: "transcript"`. A value saved this way returns when the session is resumed or forked, follows a rewind and survives compaction. A mod that records which step of a checklist the conversation has reached fits this case, because the value should follow when the user rewinds.

**Is it a keyed value that might change between your read and your write?** Use `$.store` with compare-and-set, which means making a change conditional on a version you read earlier. Read the key with its version, then call `set` or `delete` with `ifVersion`. The call acts only while the key stands at that version.

**Is it a file with the same risk?** The file calls follow the same pattern. Get a `version` from `$.fs.stat`, then pass it as `ifVersion` to `$.fs.write` or `$.fs.remove`.

**Is it a record meant for monitoring?** Since 2.1.333, any mod can send its own records to the user's OpenTelemetry collector. They are reported under the name `claude_code.plugin_event`.

| Need | Feature in 2.1.333 |
|---|---|
| Follow the conversation | `lasts: "transcript"` on `$.state.set` |
| Conditional key change | `ifVersion` on `$.store` `set` and `delete` |
| Conditional file change | `ifVersion` on `$.fs.write` and `$.fs.remove` |
| Report to a collector | `claude_code.plugin_event` |